The **Format** option in Claude Desktop's Export Configuration Template window determines which files are saved:

- **Group Policy template (ADMX)** saves `Claude-ADMX.zip`, containing `Claude.admx` and `en-US/Claude.adml`.
- **Profile Manifest (.plist)** saves `com.anthropic.claudefordesktop.plist`.
- Selecting both saves `Claude-Configuration-Templates.zip`, which holds all three files.

Each format is a configuration template, listing the settings a device management tool can set for Claude Desktop without any values.